A manual update of Claude for Android, Anthropic's mobile app for Android devices, is the step to try when the app isn't showing the latest features. In that situation the app may need to be updated by hand. The update is done in the Google Play Store app, where an "Update" button appears next to Claude for Android in the details of available updates.